**Fix with Claude Code** is the area of a Claude Managed Agents risk detection finding that hands the fix to Claude Code. Within it, **Show full prompt** displays the prompt so that an administrator can read it, and **Open in** sends that prompt to Claude Code. The alternative is **Open agent**, which lets the administrator change the flagged agent by hand.